**Empty compaction block after a pause**

*We use `pause_after_compaction` and swap out our history whenever a `compaction` block shows up. Can the block arrive with no summary in it? What then?*

It can, so the swap needs a guard. In the Claude API's threshold compaction (beta, header `compact-2026-01-12`), the `compaction` block normally carries a summary of older context, but its `content` is `None` in Python when no summary was generated. Replace your history only when both conditions hold, that the block exists and that it has content:

```python
compaction_block = next(
    (block for block in response.content if block.type == "compaction"), None
)
has_summary = compaction_block is not None and compaction_block.content is not None
```

If `has_summary` is false but a block came back, leave the messages as they are and send the continuing request with the full history and the `compact_20260112` edit.